**Build succeeds, requests fail: credentials in the Anthropic Rust SDK**

A Rust program may get through setup without an error and then see every request that needs a token fail. In the Anthropic Rust SDK this pattern fits a credential search that ran into trouble, for instance incomplete workload identity variables on a machine that has no active profile. The builder's `build` method leaves such problems to surface at request time. The exception is an unusable profile named by `ANTHROPIC_PROFILE`, which `build` reports straight away as `ConfigError::Credentials`.